Owning a Slack workspace only through a Slack Enterprise Grid is not enough for an organization to list that workspace's Claude Tag channels. Until the workspace has been set up, the Claude API responds to the listing with 404. The endpoint with this condition is the beta List Slack Channels operation, which is called with GET on `/v1/organizations/claude_tag/slack_channels`.